**Professor names in `/law-student:cold-start-interview`**

`/law-student:cold-start-interview`, the setup skill for the law-student plugin in Anthropic's claude-for-legal repository, tells Claude: "Don't ask for the professor's name." The stated reason is that typing it in at setup is friction that adds no calibration signal. The name can still be used. If it shows up on a past exam or syllabus that the student uploads, the plugin picks it up there, and names on past exams help it match patterns.